The on-call wrapper at a video-game studio retries any job whose output mentions an HTTP error. That rule hides real findings when the job is `axt-verify`, Anthropic's open-source verifier for the Access Transparency transparency log (beta), so the wrapper should branch on the exit status.

The verifier requests an inclusion proof, the evidence that an event is committed in the signed log. Three proof problems end in status `1`, a verification failure:

- The proof is refused with `400`, `401`, or `403` for an event the Compliance API's Activity Feed served.
- The proof comes back for a different `leaf_index` from the one requested.
- In `axt-verify events FILE`, which checks events already held, no proof is served before the wait runs out, although the latest checkpoint (signed log statement) already covered the event's index when the check started.

Keep the output and report these to the Anthropic account representative or Anthropic support.